**Requirements for a shared async tools library**

This specification covers an internal library that wraps async tools on the Claude Messages API for Claude Opus 4.8 and newer models. A *running result* is a `tool_result` block with `status: "running"`, and it leaves a call open. A *final result* is any other `tool_result` block, and it ends the call. A *late result* is any result for a call after its first one.

**R1. A switch that turns the feature off.** Async tools aren't available to an organization with HIPAA readiness enabled. There the API returns a 400 error for a request with the wait tool, a running result or a late result. With the switch off, the library sends none of the three.

**R2. No claims about data retention.** The library's README points readers to the feature eligibility table on the API and data retention docs page, which gives the Zero Data Retention status of async tools.

**R3. Tool search is answered once.** A call whose result has `tool_reference` blocks, as in custom tool search, can't be async. The library never sends a running result for such a call. It waits for the tool to finish and sends a single final result containing those blocks and nothing else.

**R4. Risky tools pass through a check in code.** On these models Claude continues to work while a call runs, so it can request a deploy or a payment before an approval or a check has passed. Each risky tool registers a precondition, and the library evaluates it before running the tool. Claude's interpretation of a tool result never stands in for that precondition. Teams design their handling of tool output before they build on the library.